**Q: claude-haiku-5-5, claude-fable-5-2, claude-mythos-5-2: which TypeScript SDK versions added these?**

They arrived in two different releases of the Anthropic TypeScript SDK. The model `claude-haiku-5-5` was added in version 0.132.0 on 2026-10-07. That release also added typed tool calls for the computer and browser toolsets.

The models `claude-fable-5-2` and `claude-mythos-5-2` came about a month later, both in version 1.7.0 on 2026-11-09. A project that wants an SDK version covering all three should use 1.7.0 or later. Getting there from a 0.x release means passing through 1.0.0, which marked its support for API version 2026-10-21 as a breaking change.